**`transport` in a Claude Code plugin's `lspServers` config**

`transport` is an optional field of a language server config under `lspServers` in a Claude Code plugin. It names the communication transport and accepts two values: `stdio`, which is the default, and `socket`. Claude Code accepts `socket` as a value but still runs every language server over stdio. As a result, the stdout protocol rules apply to all servers, including those whose config says `socket`.

```json
"go": {
  "command": "gopls",
  "extensionToLanguage": { ".go": "go" },
  "transport": "stdio"
}
```